**Getting from raw financial data to a decision-ready document with Claude**

An analyst who wants Claude to carry a task from source data to a finished output should split the work into ordered steps: first gather data from connected providers, then interpret it, then package the findings for the people making the decision. Claude Academy's tutorial "Financial analysis workflows with Claude" names these steps Retrieve, Analyze and Create, and together they form its three-phase approach. An investment memo, a competitive analysis presentation and a portfolio performance review all follow this same order.